Reviewing a colleague's pull request, Sofia notices that the code requests details for a specific version of a Claude artifact and then stores the response's `id` in a column meant for the version identifier. The stored values don't look like the IDs that were sent in the requests.

The Claude API compliance endpoint `GET /v1/compliance/apps/artifacts/{artifact_version_id}` returns two different identifiers. The `id` field is the artifact ID, for example `claude_artifact_abc123`. The `version_id` field is the artifact version ID, for example `claude_artifact_version_abc123`. Both are strings.

Sofia's review comment asks for `version_id` to go in the version column and `id` in a column for the artifact. The version ID is also the kind of value that the `artifact_version_id` path parameter takes.